# Worked Example: Logging Stereo Audio and Video from a Zoom Meeting

Suppose a developer wants to log how many bytes of audio and video arrive from a Zoom meeting, with audio in 48kHz stereo. The example uses the `@zoom/rtms` SDK, which receives Zoom RTMS media, in the way shown by the SDK Quickstart of the Zoom plugin's RTMS skill.

First come the credentials. A `.env` file sets `ZM_RTMS_CLIENT` to the client ID and `ZM_RTMS_SECRET` to the client secret.

Next are the audio settings. The `sampleRate` codes are 0=8kHz, 1=16kHz, 2=32kHz and 3=48kHz, so the developer picks 3. The `channel` codes are 1=Mono and 2=Stereo, and since stereo is limited to OPUS, `codec` has to be 4. These match the quickstart's sample values, which also request raw audio, per-participant streams, 20ms chunks and 960 samples per frame. The settings must be applied before the join.

```javascript
import rtms from "@zoom/rtms";

const RTMS_EVENTS = ["meeting.rtms_started", "webinar.rtms_started", "session.rtms_started"];

rtms.onWebhookEvent(({ event, payload }) => {
  if (!RTMS_EVENTS.includes(event)) return;

  const client = new rtms.Client();

  client.setAudioParams({
    contentType: 2,
    codec: 4,
    sampleRate: 3,
    channel: 2,
    dataOpt: 2,
    duration: 20,
    frameSize: 960
  });

  client.onAudioData((buffer, timestamp, metadata) => {
    console.log(`Audio from ${metadata.userName}: ${buffer.length} bytes`);
  });

  client.onVideoData((buffer, timestamp, trackId, metadata) => {
    console.log(`Video from ${metadata.userName}: ${buffer.length} bytes`);
  });

  client.join(payload);
});
```

The two callbacks have different signatures. Audio receives three arguments, as screen share does through `onShareData`. Video receives four because of `trackId`, and its data consists of H.264 NAL units or JPG/PNG frames.